**Q: What does the Claude agent from anthropics/oncall-kit actually do all week?**

According to the kit's ONBOARD.md, the agent has four regular jobs. It watches the alert channels, posts a first-pass diagnosis when an alert fires, keeps the incident log, and writes the Monday handoff. The agent is read-only, so it never deploys, reverts, restarts or flips anything. The guide puts the division of labor as "it proposes, humans act." How the agent behaves is set by markdown files in the repository, namely the playbooks and the policy, and every change to those files goes through a pull request.